`/cold-start-interview` and `/build-guide` are professor commands in Anthropic's Claude for Law School Clinics plugin. The first is a one-time clinic configuration covering practice areas, jurisdiction, supervision style and upload of the handbook or rules. The second authors a guide for a single practice area, containing intake questions, a pedagogy posture (assist / guide / teach), review gates and cross-plugin checks. `/build-guide` tunes skills for that one practice area and is not a replacement for `/cold-start-interview`.